Three teams at a software company have asked the IT director to let them connect AI agents to their work systems. She is tempted to refuse all three, and a colleague suggests approving everything to keep people happy. Anthropic Deputy CISO Jason Clinton, in his CISO guide to agentic AI, warns against both responses. Saying "no," he writes, produces shadow adoption, meaning employees connect agents without telling security, and that adoption has zero telemetry and generally no off switch. Saying "yes" without controls produces incidents, and he says a company's first serious agent incident will set its AI program back. His alternative is to make agentic risk legible and bounded, so the director can accept the requests whose risks she can manage.